**A refused token exchange versus a passed-through response in Claude Tag**

When Claude uses a federated connection in Claude Tag, an answer from your gateway or from the cloud API itself comes through unchanged, so the status Claude sees is the one that service sent. A refusal of the token exchange looks different. If AWS, Google Cloud, or your authorization server turns down the exchange, that is the usual cause behind an HTTP 502 with a reason starting "injection failed".